A Word comment can exist in a .docx file and still be invisible, because nothing ties it to the text yet. Anthropic's docx skill, in the anthropics/skills repository, describes this state: the comment files are written, but the markers are missing from `word/document.xml`. Placing the `<w:commentRangeStart>`, `<w:commentRangeEnd>` and `<w:commentReference>` markers anchors the comment to specific text. The snippet containing them is printed by `scripts/comment.py` once it finishes writing the comment files.